**The Email Agent Demo's `.env` file**

The `.env` file is the environment file of Anthropic's Email Agent Demo, a sample email client powered by Claude and the Claude Code SDK. It is created by copying the provided example file:

```bash
cp .env.example .env
```

The user then enters the Anthropic API key and the email credentials in it. Those values are stored as plain text, so the demo should only be run locally on a personal machine.